A logistics company keeps an internal access dashboard, and its database stores one group ID per team. When someone opens a team's page, the developer downloads every group in the company's Claude Enterprise (claude.ai) organization and searches for the matching ID, just to show a name.

One lookup does the job. In the Admin API, `GET /v1/organizations/rbac_groups/{rbac_group_id}` returns a single group by ID. It needs an Enterprise Admin API key with the `read:rbac_groups` scope. The Python SDK method is in the beta namespace:

```python
client = anthropic.Anthropic()

group = client.beta.organization.rbac_groups.retrieve(
    "rbac_group_01UvWxYzAbCdEfGhIjKlMn"
)

print(group.id, group.name, group.source_type)
```

The result exposes `id`, `name` and `source_type`. That last field separates groups the enterprise created itself (`direct`) from groups provisioned by an identity provider (`scim`), which can be read but not modified through the API.